Claude Desktop v6.28899.6, released on 2026-11-20, bundled Claude Code 2.1.330 and changed the Claude Code version that SSH hosts need to the same number, 2.1.330. The change mattered to administrators who install Claude Code on their SSH hosts themselves or serve it from their own mirror. They had to add 2.1.330 there before computers took the update. Until that version was in place, updated computers couldn't start SSH sessions on those hosts and might not reach sessions that were already running.